**Can the `anthropic` Rust client send a raw POST to a path I give it, with my own JSON payload?**

Yes. For endpoints that have no dedicated method, the client in the Anthropic Rust SDK (beta) exposes HTTP methods such as `get()` and `post()`, and you pass them the endpoint's path. To attach a JSON request body, chain `json_body()` with a reference to the value, then await the call:

```rust
let body = json!({ "name": "my-widget" });
let widget: Value = client.post("/v1/widgets").json_body(&body).await?;
```

The path `/v1/widgets` and the payload are placeholders, so substitute the Claude API endpoint and fields you actually need. In this example the result is bound to a generic JSON `Value`.